An agent's system prompt is sent as one string when the agent is created, for example a prompt beginning "You are a general-purpose agent that can research, write code, run commands". It belongs in the `system` field. Labels go in `name` and `description`, and key-value pairs such as `{"foo": "bar"}` go in `metadata`. All four fields are part of the JSON body of a Create Agent request, the `POST /v1/agents` call in the Managed Agents beta of the Claude API.